Certain sequence motifs are chemical liabilities in a designed binder: deamidation sites ranked NG ≫ NS > NT/NN, the Asp isomerisation motifs DG and DS, Asp-Pro, exposed Met or Trp prone to oxidation, N-X-S/T sequons, free Cys and an N-terminal Gln. Each is recorded with its solvent exposure and whether it belongs to the interface. Canonical cut sites for trypsin, chymotrypsin and Asp-N are listed when they fall in loops with high SASA (solvent-accessible surface area). The motif list is item B1, and the protease list item B5, of Anthropic's binder-gauntlet skill.